Key order in the request body matters on Claude Models on Google Cloud (Google managed) for anyone using prompt caching along with the Resumable Messages beta. A turn that is resumed spans several requests, and some top-level fields can differ between them, for example `server_timeout_minutes` or `stream`. Each field that changes, and `resumption` too, must be placed later in the body than `messages`, in all requests. The Python, Go, Java, and PHP SDKs are the exception: with those, an unchanged `max_tokens` replaces the ordering.

One valid order for a turn where `stream` changes:

```text
messages
stream
resumption
```